What has to be in the very first call so that a long answer can be continued later? A developer at a solar-installer training company asks this before generating a book-length field course in Python.

The answer is Resumable Messages, in beta on the Claude API, which lets a paused assistant turn finish in later requests. The opening request needs three parts: the `anthropic-beta` header with the value `resumption-2026-10-08`, a user message, and a `resumption` field whose type is `enabled`. No resumption token is sent yet. In the Anthropic Python SDK, `betas` names the beta:

```python
import anthropic

client = anthropic.Anthropic()

with client.beta.messages.stream(
    model="claude-opus-5-6",
    max_tokens=32768,
    messages=[{"role": "user", "content": "Write a 20,000-word rooftop solar course."}],
    resumption={"type": "enabled"},
    betas=["resumption-2026-10-08"],
) as stream:
    response = stream.get_final_message()

print(response.stop_details)
```

If the turn pauses with a token, it appears under `stop_details.resumption`. A short response might get none.